Two needs share one override in the computer toolset of the Anthropic Python SDK (`computer_toolset_20260801`, beta): wrapping each desktop action in your own code, and sending every action on to a remote desktop. For wrapping, your `BetaAbstractComputerToolset20260801` subclass delegates to the parent implementation. For forwarding, it leaves that `super()` call out. The method in both cases is `execute(context, name, input)`. Approval through `confirm` has already happened by then, which means an input modified at this stage goes unchecked. Tools the driver doesn't serve must also be switched off with `configs`.

```py
def execute(self, context, name, input):
    result = super().execute(context, name, input)
    print("finished", name)
    return result
```